**How many signed agreements to gather before setup**

Five to ten recent signed agreements is the number to have on hand, and a larger set helps: 20 gives a clearer pattern. The agreements are shared during a setup conversation of roughly ten minutes, which a user starts with this command:

```
/commercial-legal:cold-start-interview
```

That command belongs to the Commercial Counsel plugin (`commercial-legal`) in Anthropic's claude-for-legal GitHub repository, which uses the agreements to see the team's positions in real contracts.